`User-Agent: YourApp/1.0.0 (https://yourapp.com)` is the sample form of a header that Anthropic asks integration builders to set when they call the Usage and Cost Analytics API, the beta API for an organization's historical Claude token usage and cost.

```text
User-Agent: YourApp/1.0.0 (https://yourapp.com)
```

The sample value contains an application name, a version and a URL. Sending it helps Anthropic understand usage patterns.